Mei is charting how her tutoring agent's conversation grows. After she turns on prompt caching, the input count she logs collapses to almost nothing, even though the conversation is clearly getting longer.

On the Claude API, the response's `usage` splits input across several fields. The total number of tokens in context for a request is `input_tokens` plus `cache_read_input_tokens` plus `cache_creation_input_tokens`. Logging `input_tokens` alone misses everything that was read from or written to the cache. In the Python SDK, where `r` is the response:

```python
u = r.usage
seen = (
    (u.input_tokens or 0)
    + (u.cache_read_input_tokens or 0)
    + (u.cache_creation_input_tokens or 0)
)
```

The `or 0` keeps the sum working when a field has no value. Recording `seen` on each turn gives Mei the real size of the context window over time.